The `anthropic` crate is the Anthropic Rust SDK for the Claude API, and `cargo add anthropic` puts it into a project. The quickstart pairs it with Tokio, an async runtime, enabled with the `macros` and `rt-multi-thread` features. The program lives in `src/main.rs` and starts with `cargo run`.

```bash
cargo new claude-quickstart && cd claude-quickstart
cargo add anthropic
cargo add tokio --features macros,rt-multi-thread
# after editing src/main.rs:
cargo run
```